If a Claude Sonnet 5.6 request omits the `structured-outputs-2025-11-13` beta header but still sends `output_format`, expect a 400 error. The parameter is deprecated, and it can linger in structured outputs code written for Claude Haiku 4.5 or Claude Sonnet 4.5. Take its value and place it in `output_config.format`, which the Ruby SDK calls `output_config.format_`, the Java and PHP SDKs call `outputConfig.format`, and the C# and Go SDKs call `OutputConfig.Format`.